tres-onboarding, a skill in the TRES Finance plugin for Claude Code, gives Claude three tasks before the pipeline starts. First, it confirms that the user wants a full onboarding, and if the request is ambiguous it asks whether they want the whole flow or only a specific step. Second, it collects context about the entity. Third, it shows the 8-step roadmap as plain text so the user knows what to expect.